Admin and Billing are the only roles in a customer's Claude Console organization that can approve a link under linked billing, Anthropic's beta feature for billing a platform's customers directly. Anyone else who tries is sent back to the platform's app with an access denied error, so the platform should plan a handoff, such as a way to pass the request to an administrator. One approval covers the whole organization. The link belongs to the organization and stays active if the approver leaves.